Who added a given connector to a Claude Enterprise organization? The beta Claude Connectors API answers in `created_by`, with `user_actor` for a member, `api_actor` for an Admin API key (its `api_key_id` starts with `apikey_`) or `system_actor` for an automated Anthropic process. A member who has left or deleted their account shows null `name` and `email_address`. Two cases yield null for the whole field. One is a connector added before 2026-07-01 UTC at the URL of a default connector, which either Anthropic or a member may have added. The rarer one is an adding account that no longer exists.